The hardest case of a math standard is the one that students working below level most need to meet, with scaffolds in place, rather than the one to drop for them. On that reasoning, narrowing what a standard demands of those students does not count as differentiating a lesson. Claude is therefore told to keep the original standard, and each of its elements, at all three tiers. Anthropic's `k12-lesson-differentiation` skill sets this out as rule R2 (standard scope preservation) in `references/math.md`.